**Claude's answers in my app are long and take a while to finish. Fix?**

Manage the output tokens. Anthropic's "Latency Optimization on the Claude API" cookbook lists output token management as one of its latency levers, with two techniques: prompt for shorter answers, or use structured outputs.

The delay you describe corresponds to time to last token (TTLT), which is how long it takes to get the entire final response. That is one of three measures the cookbook uses, along with time to first token and output tokens per second. After changing the prompt or switching to structured outputs, run the new version through an eval that checks quality as well as speed, because a fast agent is easier to build than one that stays correct.